`POST /v1/organizations/spend_limit_increase_requests/{id}/approve` is the Claude Enterprise Admin API endpoint that approves a member's request for a higher usage credit spend limit. It writes the same per-user spend limit row that `POST /v1/organizations/spend_limits` writes, and it also resolves the request. The direct endpoint sets the limit only: a pending request from that member does not transition. Both calls are POST requests, so the Admin API key needs the `write:spend_limits` scope. The API is in public beta for organizations on Enterprise plans with usage credits enabled.